**Claude Code version and session for file transfer tests**

The `latest` release channel supplies the Claude Code version for testing experimental connector file transfers: start the newest version from it. One exception applies. If Anthropic gave you a version to test with, install that version, turn off auto-updates, and start it in your terminal. Either way, sign in with the Claude account that you added the connector to, with no API key set. Then quit, open a new terminal, and start an interactive session that is not in plan mode or Don't Ask mode.